**Q: Second message in a cached Claude conversation. How much of the first request actually gets reused?**

In the Claude Cookbook's multi-turn prompt caching example (August 14, 2024, claude-sonnet-4-5 through the Claude API), everything that turn 1 stored was reused. Turn 1 wrote 187,360 tokens to the cache, mostly the text of Pride and Prejudice in the system prompt. Turn 2, asking "Who are Mr. and Mrs. Bennet?", read all 187,360 of those tokens back and wrote only 36 new ones. The setup put `"cache_control": {"type": "ephemeral"}` on the system prompt block and on the latest user message. The reads appeared in `usage.cache_read_input_tokens` and the writes in `usage.cache_creation_input_tokens`.